**Q: Once our admin consents for the whole tenant, can Claude read every mailbox and SharePoint site in the company?**

No. Claude's Microsoft 365 connector uses delegated permissions, meaning Claude acts on behalf of each individual user. It can reach only the data that the user already has permission to view in Microsoft 365. If an employee can't open a particular SharePoint file themselves, Claude can't open it for them.

The permissions are also read-only by default. Claude can send, create, or update content only if write tools are enabled. The one-time consent from a Microsoft Entra Global Administrator authorizes the integration for the tenant's work and school accounts, and each member then connects Microsoft 365 to their own Claude account.